Monitoring connection quality in a session run by the Zoom Video SDK UI Toolkit is split by kind of media. Quality stats for sharing arrive through `subscribeShareStatisticData()`, those for video through `subscribeVideoStatisticData()`, and those for audio through `subscribeAudioStatisticData()`. The Zoom plugin's ui-toolkit skill, in Anthropic's knowledge-work-plugins repository, calls this trio the statistics methods and treats quality statistics as an advanced topic.